**I want client-side validation for Claude Tag Bundle instructions before calling Update Bundle. What should it check?**

Update Bundle, part of the beta Claude Tag API for Claude Enterprise organizations, returns `400` in three cases that you can mirror:

- The text exceeds 10,000 bytes of UTF-8. Measure encoded bytes rather than characters.
- The text is non-empty yet has no visible character, for example white space alone.
- The text contains hidden characters, such as control characters, directional formatting characters, or runs of invisible characters.

Allow tabs, line feeds, and carriage returns, because they don't count as hidden. One exception matters if you resend what's already there: when the text is identical to the stored instructions, the API skips the visible-character and hidden-character checks.